**Q: Our main repos were already cleared by other scanners. When rolling out Claude Security, we can skip those and start with the unscanned ones, correct?**

That is the opposite of what Anthropic's AI-native SDLC playbook recommends for Claude Security, the hosted scheduled-scanning service. The first full scan should cover the most critical repositories, including ones scanned before by other tools or by earlier models. It serves as the baseline, and it will likely surface findings in code that was considered clean.

Before that scan, the security lead connects the repositories and organizes them into projects by repo, service or team, so ownership of findings is clear. Afterwards each project gets a schedule. Weekly is a sensible default for actively developed services, and scans can be scoped to a directory or branch where a repository is large or mixed.